**What `pivot.claude.ai` carries in Claude for M365**

`pivot.claude.ai` is an Anthropic domain used by Claude's Office add-ins. Domains of this kind serve the add-in's interface, feature configuration, and operational telemetry, not prompt or response content. In all configurations, prompts and responses travel only to the chosen inference provider. Dictation and icon search in PowerPoint are exceptions, since they send content through `pivot.claude.ai`. Both features are available only when users sign in with a Claude account and inference goes to `api.anthropic.com`.